Wei runs a bookkeeping agent that uses one tool of his own and several from an MCP (Model Context Protocol) server called `ledger`. To switch on the server's `post_entry` tool mid-conversation, he plans to refer to it as `ledger_post_entry`, the same way he names his own tool.

In the Claude beta Messages API, a `tool_addition` block makes a tool available, and its `tool_reference` form does not accept that composed `{server}_{name}` name, which the server assigns to MCP-resolved tools. A `tool_reference` names a single tool that is declared in `tools` or defined by an earlier `tool_addition` block, using the name the model calls it by. That `name` must match `^[a-zA-Z0-9_-]{1,128}$`.

```json
{"type": "tool_reference", "name": "format_invoice"}
```

This works for his own `format_invoice` tool. For `post_entry` he needs `mcp_tool_reference` or `mcp_toolset_reference`.